**Q: Can I hand Claude Code a task, walk away, and trust whatever it produces?**

Not blindly. Claude Code, Anthropic's agentic coding tool, isn't perfect and can make mistakes like any other tool. Three kinds to watch for are misunderstanding your intent, introducing a bug, and over-engineering a solution. For example, you might ask for a small fix and get something more elaborate than the problem needed. Staying in the loop, meaning you follow what Claude Code is doing while it works on your project, helps you catch these problems early.